**Telling a finished answer from a refused or truncated one**

A declined reply or a cut-off reply from Claude can look like an empty answer if a client never asks why generation ended. The Model Context Protocol (MCP) tutorial client, docs version 2026-07-28, therefore tests for three cases: a request for tools (`tool_use`), truncation (`max_tokens`) and a decline (`refusal`). A response that matches none of them counts as a complete reply, and its value is usually `end_turn`. All of these values come from one field of the Anthropic Messages API response, `stop_reason`.